An engineering lead with a small team worries that each newly released model will mean weeks of setup before anyone can try it. Brex software engineer Jin Shao described a different experience in Anthropic's case study on Brex, which runs Claude in Amazon Bedrock. Shao said, "The streamlined deployment and monitoring capabilities in Amazon Bedrock have accelerated our development process." According to Shao, Brex can rapidly test new Claude models as they are released and scale its implementation without managing separate infrastructure. Shao added that this lets the team focus on building experiences for customers rather than managing complex systems. The engineering lead can weigh the claim as one customer's report, from a company that already hosted its services and databases on AWS.